**Q: Surely the middle arm of the preserved-thinking A/B/C test is where I apply half my fixes, to see progress?**

No fixes belong in it. Arm 2 of the three-arm protocol for a Claude API preserved-thinking migration runs exactly the harness you have today, the same one behind Arm 1's existing score. The single difference is that `drop_block` is set. On models with preserved thinking, such as Claude Mythos 5.1, that setting makes a request with an edited history lose the reasoning after the edit point rather than fail as it would under `error`.

For this measurement, put `drop_block` in the eval runner's configuration and never in production code. The fixes arrive in Arm 3, which reruns the same frozen inputs with `drop_block` set again.